**Self-hosted runner: what happens if two repos in one session have the same folder name? Also, where do debug logs end up?**

Claude Code 2.1.319 changed both. For `CLAUDE_RUNNER_CHECKOUT_PATH`, each repository in a session now gets its own folder. When a folder name is already taken in the session, the runner adds `-2`, `-3` and so on at the end.

For logs, the release removed the end-of-session upload of a session's debug log. A failed session's log stays on the runner host unless `--remove-session-state` is set. To investigate a failure, look on the runner host, and leave that flag unset if you want the log kept there.